**How to send a coding task from Slack to Claude Code**

These steps follow Anthropic's December 8, 2025 description of the Claude Code and Slack integration, which launched in beta as a research preview.

**Before the first task**

1. Make sure the Claude app is installed in your Slack workspace. It is installed via the Slack App Marketplace.
2. Authenticate with your Claude account.
3. Confirm that you have access to Claude Code on the web. Claude needs this in order to route coding tasks.

**Making a request**

4. Mention @Claude in Slack and describe the work. Claude reviews your message to determine whether it is a coding task, and if it is, a new Claude Code session is created automatically. You can also tell Claude manually to handle the request as a coding task.
5. Let Claude collect the background. It gathers recent messages from the channel and the thread and feeds them into the session. The same context is used to choose, automatically, which repository the task runs on. The choice is made among the repositories you have authenticated to Claude Code on the web.

**Following the work**

6. Watch the Slack thread, where Claude posts status updates as the session progresses.
7. When the session is complete, use the two links in the thread. One leads to the full session, where you can review the changes, and the other is a direct link to open a pull request.